The Role field on the Account tab in Claude for Government shows what you are allowed to manage. There are three roles: User, Owner, and Primary Owner. A User administers nothing, while the two owner roles manage an organization's users, seats, and settings. You cannot change the field yourself, so ask your organization's owner if the role listed for you is wrong.